**Endpoint status values in Inference hooks**

*Writing a runbook. What states can the endpoint status take, and is there a metric for how often we deny?*

**Endpoint status**, in the endpoint health area of the Inference hooks settings page for Claude Enterprise organizations, has four values: Healthy, Tripped, Not enforcing, and Not configured. You see Not configured before an endpoint has been saved.

For denials, look at **Block rate**. It's the share of verdicts from your AI security server (the HTTPS endpoint that allows or denies what you send it) that were denials. Note one condition in the runbook: the metric is displayed while the rollout percentage is below 100, so on-call staff shouldn't count on finding it at full rollout.